The legacy error sub-range of the Model Context Protocol (MCP) specification 2026-07-28 runs from `-32000` to `-32019`. Implementations allocated its codes before MCP introduced its policy of partitioning the JSON-RPC server error range. New codes MUST NOT be allocated in it, and new implementations SHOULD NOT use its codes at all. Receivers MUST NOT assume any specific meaning for these codes, apart from `-32002`, which meant resource not found in versions 2025-11-25 and earlier.